`anthropic.claude-haiku-4-5-20251001-v1:0` is the dated ID for Claude Haiku 4.5 on Amazon Bedrock (`bedrock-runtime`). Claude models before the 4.6 generation follow this format on that endpoint:

```text
anthropic.claude-{name}-{major}-{minor}-{YYYYMMDD}-v1:0
```

The ID begins with `anthropic.`, includes the snapshot date and ends in `-v1:0`. Calling one of these models takes one more step, which is adding an inference profile prefix, such as `global.` or `us.`, to the ID.